The sampled flag, part of the W3C `traceparent` header, affects a Claude API request in two places when it's off. First, the API emits no OpenTelemetry span for that request. Second, MCP servers connected through the Messages API's MCP connector or the Managed Agents MCP connector still receive a `traceparent` in `params._meta`, and the API keeps the flag off in it. Reading the flag lets the MCP server tell whether to record its own spans.